# How to redeploy a Helm MCP tunnel after fixing its domain or ID

These steps are for a Claude Enterprise MCP tunnel installed with Helm, whose server certificate is issued by the tunnel's setup component. They assume that `tunnel.domain` or `tunnel.id` is already corrected in `values.yaml` but not deployed, and that you hold any credentials the correct tunnel requires. Substitute your install name for `mcp-tunnel` if it differs. Research preview tunnels need release 3.0.0 or later.

**1. Get the upgrade command ready, but don't execute it.** Fill in the chart version and digest you recorded. Skip this step if you use Argo CD.

```bash
helm upgrade mcp-tunnel \
  oci://us-docker.pkg.dev/anthropic-public-registry/charts/tunnel:<chart-version>@<chart-digest> \
  -n mcp-tunnel \
  -f values.yaml --set setup.force=true &&
  kubectl -n mcp-tunnel rollout status deployment/mcp-tunnel &&
  kubectl -n mcp-tunnel get pods -l app.kubernetes.io/component=gateway
```

**2. Clear the domain that setup stored.** From this moment until setup passes, no new pod can start, which is why step 1 comes first.

```bash
kubectl -n mcp-tunnel patch secret mcp-tunnel -p '{"data":{"tunnel-domain":null}}'
```

**3. Run setup without delay.** Execute the command from step 1. On Argo CD, start a full sync instead, and leave `setup.force` out.

**4. Let the rollout finish.** Once setup has passed, wait for any rollout to end and for this listing to contain no `Terminating` pod:

```bash
kubectl -n mcp-tunnel get pods -l app.kubernetes.io/component=gateway
```

**5. Restart the deployment.** The upgrade doesn't replace the pods every time, so restart them yourself:

```bash
kubectl -n mcp-tunnel rollout restart deployment/mcp-tunnel
```

Finish by testing the tunnel with a tool call.